**Availability of the unified Claude experience**

The unified Claude experience, where chat and Claude Cowork share a single conversation, is available under these conditions:

- **Pro, Max, and Ultra plans:** on web, desktop, and mobile.
- **Team and Enterprise plans:** only where **Chat and Cowork unified** is turned on.

Accounts on the same plan can still differ in whether the experience has been enabled for them yet.